**Q: We generate our Claude Code policy with a `policyHelper` program. I assumed a bad value in its output just gets dropped, like in a managed settings file. Right?**

That assumption is wrong for helpers. A `policyHelper` is an executable, named in your MDM policy or managed settings file, that Claude Code runs at startup to compute managed settings, and Claude Code holds the `managedSettings` object it emits to a stricter standard. The entry repairs are the same, so something like one invalid permission rule is skipped. But if any schema violation remains after those repairs, the whole helper run fails. At startup, Claude Code then refuses to start, just as it does when a helper exits with a non-zero code.